**Embed the picture or point to it**

There are two ways to get an image into a Claude Messages API request: include its contents or give its address. Including the contents takes three fields, namely the type `base64`, the encoded `data`, and a `media_type` like `image/jpeg`. Giving the address takes two, the type `url` and the `url` value itself. Either set of fields forms the `source` object inside the image block. In JSON, the address form reads:

```json
{
  "type": "image",
  "source": {
    "type": "url",
    "url": "https://platform.claude.com/docs/images/vision-example.jpg"
  }
}
```